A survey-analysis tool shows "You canceled setup" whenever its billing connection step comes back with `access_denied`. A market researcher objects that she never canceled anything.

The tool relies on Linked billing, the Claude API beta feature in which a customer's Claude organization pays for an app's usage after approval on `auth.claude.com`. At least two approval outcomes send `access_denied` to the app:

- The person clicks **Cancel**. No connection is made, and the app receives the error when the browser comes back.
- The person lacks the Admin or Billing role in any organization that is eligible to link. The page has no organization to offer, and the app receives the error if the person goes back to it.

The error has other causes too. Wording such as "The link wasn't completed" suits the tool better than assuming a cancellation.